A junior advisor hopes his firm's new tool will simply tell him which of three funds is best and how much of each a client should hold. According to its disclosure, the Claude for Financial Advisors plugin does not do that. It supports professional workflows but does not provide investment advice, personalized recommendations, suitability determinations, portfolio allocations, target prices or rankings. Nor does it provide recommendations regarding any security, investment, financial product, transaction, counterparty or strategy. The README describes the division of work: Claude gathers, organizes, summarizes, compares and presents information, while the advisor exercises judgment, makes the recommendation and gives the advice. The choice among the funds stays with him.